Marcus handles investor relations for a fund and is often asked for paperwork. Before adding anything to Claude, he scans the tool list to see whether files are covered or only figures.

The AngelList plugin for Claude lists two tools for documents:

- `get_document`
- `download_document`

They match what AngelList's Claude marketplace listing says elsewhere. Documents appear among the lookups that it says should be instant, and they are among the things a fund manager can query across every vehicle after authenticating once through AngelList MCP. The listing also says that users can ask for the underlying document to verify an answer.

Marcus's answer is that files are covered: one tool is named for getting a document, and the other is named for downloading one.